**Cross-posting: how subagent requests reach the client**

A multiagent session in Claude Managed Agents (beta) consists of a primary thread, where the coordinator agent runs, and further threads for the agents it delegates to. Each thread is an isolated event stream. A client could not easily serve many such streams, and it does not have to, because the platform copies any subagent request that needs the client onto the primary thread. This copying is called cross-posting.

Three situations trigger it:

1. A tool call pauses for approval under the `always_ask` permission setting.
2. A tool call pauses under `auto` because no determination was reached.
3. A custom tool call needs its result from the client.

The cross-posted request carries `session_thread_id`, which names the thread it came from. Watching the session stream is therefore enough to see everything that awaits an answer. A call that the server denies under `auto` is different: it is not cross-posted, and the subagent continues running.

Replies are addressed to the call, not to the thread:

| Request | Reply event | Routing field |
|---|---|---|
| Approval | `user.tool_confirmation` | `tool_use_id` |
| Custom tool | `user.custom_tool_result` | `custom_tool_use_id` |

Since the server finds the right thread from that ID, the client leaves `session_thread_id` out of its reply.

Cross-posting extends to dynamic workflows, in which a run works through many pieces, such as hundreds of documents. The run's threads post their calls to the primary thread in the same way. The client should respond to each of these events when it arrives instead of holding replies until a `requires_action` idle.